While building a library catalog assistant in Java, an engineer wants to tell Claude what a search function is for and what each argument means, and would prefer not to keep a separate JSON file next to the code. With the beta tool runner in the Anthropic Java SDK, which executes tools automatically when Claude requests them, those explanations live on the tool's input class as Jackson annotations.

Two annotations from `com.fasterxml.jackson.annotation` do the work. `@JsonClassDescription` goes on the class and becomes the description of the whole tool. `@JsonPropertyDescription` goes on every public field and becomes the description of that one parameter.

```java
import com.fasterxml.jackson.annotation.JsonClassDescription;
import com.fasterxml.jackson.annotation.JsonPropertyDescription;

@JsonClassDescription("Search the library catalog")
static class SearchCatalog {
    @JsonPropertyDescription("Title or author to look for")
    public String query;
}
```

The class is then passed to `BetaRunnableTool.of` along with the lambda that performs the search.